**Q: If a treatment assignment is revealed in an emergency, Anthropic's clinical-trial-protocol skill automatically drops that participant, doesn't it?**

It does not set that outcome. The skill (anthropics/healthcare repository) requires protocol Section 6.4 of a blinded trial to specify whether the participant continues or discontinues after emergency unblinding. Emergency unblinding means revealing the treatment, and it is permitted in a medical emergency that requires knowing that treatment. The protocol describes how it is done, through a 24/7 phone line or a break-the-seal envelope, and what documentation is required. Section 6.4 separately covers planned unblinding and states when it occurs, with after database lock or after the primary analysis as the listed options.